**Continuous evaluation of Claude agents**

Continuous evaluation means creating evaluation criteria and testing an agent's performance against real scenarios on an ongoing basis. For agents built on Claude, rigorous testing of this kind is the only reliable way to make them effective. The testing covers prompts and tool descriptions, and the resulting feedback loop is essential for identifying weaknesses and improving reliability.